**Q: Ran the `add-imap-uid.sql` migration in the email-agent demo and `imap_uid` is empty for all my old messages. Did it fail?**

That result is expected. In the email-agent demo from anthropics/claude-agent-sdk-demos, `add-imap-uid.sql` adds the `imap_uid` column to the `emails` table, and existing emails have `NULL` in it. The column holds IMAP server UIDs, and those get populated for new emails synced after the migration.

So a database migrated with messages already in it ends up with two kinds of rows: older ones showing `NULL`, and later-synced ones carrying a UID. Your old messages are otherwise still there, because the demo's migrations are additive and don't delete data. To see UIDs appear, look at emails that sync after you applied the migration.